Running Haiku 5.5 in Claude Code over the Amazon Bedrock Invoke API takes two things. First, Claude Code must be at v2.1.293 or a later version. Second, you name the model by its Anthropic model ID when launching Claude Code, using the `--model` flag. The full command is `claude --model claude-haiku-5-5`, where `claude-haiku-5-5` is that ID.